An open-source note-taking plugin has a thin function that forwards a caller's options to Claude. Its only coverage is a test that passes a randomness value and confirms it arrives. A contributor upgrading to the `anthropic` Python SDK 1.x proposes removing the test, since `temperature`, `top_p` and `top_k` now raise `TypeError` on `messages.create()`.

The forwarding still needs checking, so the test should change its subject. `stop_sequences`, `metadata`, `service_tier` and `max_tokens` are all valid Messages parameters in 1.x, and any of them proves that options get through.

```python
# Before
sent = forward_options(top_k=5)
assert sent["top_k"] == 5

# After
sent = forward_options(stop_sequences=["END"], max_tokens=256)
assert sent["stop_sequences"] == ["END"]
assert sent["max_tokens"] == 256
```

`forward_options` stands for the plugin's test helper, which returns the arguments handed to `messages.create()`. The rewritten test guards the same behaviour using parameters that 1.x accepts.